Agent-with-container is the vision setup that delivers the full benefit from Claude Fable 5.1 on complex visual inputs. It has three ingredients. The model runs as an agent, it has access to a container where the raw images or videos are stored, and that container includes basic image-processing libraries such as PIL and OpenCV. With these in place the model can analyze, crop, and visually verify iteratively, which is how it works best on material like dense charts.